**The `api_key_not_restricted_to_organization` error code**

`api_key_not_restricted_to_organization` may appear in `error.details.error_code` on a 400 from `GET /v1/compliance/review/items/{item_id}`, the beta Compliance API endpoint of the Claude API for reading flagged messages. It means your API key covers all organizations under a parent that has the Compliance API turned off. To fix it, create a new key in the organization where the current key was created, which has the Compliance API on, and choose "Only this organization" if that option is shown.